An engineer at a freight-tracking company is connecting the company's own bucket to a Claude workspace. The first attempt was refused because of the transcripts setting, so she removed that field and tried again. The second attempt failed too, with a code she hadn't seen before.

She is using the Admin API attach request for customer-owned storage under Enterprise Frontier Safeguards, which is in beta on Claude Platform. Dropping `transcripts_storage` is an allowed retry after a refusal, and if Anthropic accepts it, only `safeguards_storage` gets attached. Acceptance isn't guaranteed, though. Her request without `transcripts_storage` returned `transcripts_storage_required`.

That code leaves two ways forward. She can use a bucket that is able to receive Transcripts and Safety Cases, or she can contact her company's Anthropic account team.